**When deliveries keep failing**

An unbroken run of failed deliveries eventually makes the Claude API disable a telemetry destination (an organization's registered OpenTelemetry endpoint). The run must last longer than a threshold set by Anthropic, a value that lies outside the API contract, and contain no successful delivery. The latest failure decides which label the destination gets in `state.reason`. An invalid address as the latest failure gives `invalid_address`, and otherwise the label for this kind of shutdown is `sustained_failure`.